Some organizations find that the Compliance API's local session endpoints, which cover sessions on users' machines, return Cowork and Claude Code data but nothing from other Claude apps or add-ins. In those same organizations the local session data is stored for 30 days. Both the product limit and the storage period apply when the organization has HIPAA readiness enabled.